Where does a cleanup start when four people built an agent and each stored secrets differently? A developer at a language-flashcard company faces that question after learning that the agent's sandbox scripts should stop calling Claude directly.

For Claude Managed Agents (beta), moving Claude API calls out of a `limited` cloud sandbox begins with an inventory. It covers the files, repositories, agent prompts and deployments that sessions use. Three strings reveal API keys and Claude Code routine tokens:

```bash
grep -rnE 'ANTHROPIC_API_KEY|sk-ant-|claude_code/routines' .
```

Access tokens and self-hosted worker credentials have separate search terms: `ANTHROPIC_AUTH_TOKEN`, `ANTHROPIC_PROFILE`, `fdrl_`, `ANTHROPIC_ENVIRONMENT_KEY` and `ANTHROPIC_WORK_SECRET`. The developer also checks vault credentials for API keys from any Claude organization. Each key found is then traced to the sandbox code that calls the Claude API with it.